# Case Study: The Tool Set of Claude Code

Claude Code is an agent, meaning that Claude is given a goal and tools and works out how to combine them. Claude Academy's course on Claude with Google Cloud's Vertex AI uses it to demonstrate the key practice for building effective agents: provide reasonably abstract tools that Claude can combine creatively, not hyper-specialized tools that each solve one specific problem.

## What Claude Code has

The course lists these generic, flexible tools:

- `bash` runs commands.
- `glob` finds files.
- `grep` searches file contents.
- `LS` lists files.
- `read` reads a file.
- `write` creates a file.
- `edit` edits a file.
- `webfetch` fetches a URL.

## What Claude Code lacks

No tool in the list is named for a software development job. Claude Code has no "Refactor" tool, no "Run Tests" tool, no "Install Dependencies" tool and no "Create Migration" tool. It still accomplishes tasks like these, by figuring out how to combine the basic tools that are available.

## How a missing tool gets replaced

Dependency installation shows the pattern. Claude Code first reads the project's files to understand the configuration. It then uses `bash` to run the installation commands appropriate to that configuration. Reading files and running commands, two general abilities, together do the work that a dedicated "Install Dependencies" tool would otherwise do, and both remain available for other tasks.